**My Python stream loop breaks on `end_turn`. After I interrupted a Claude Managed Agents session with new instructions, it exited before showing any of the redirected work. Bug?**

Your loop stopped at the end of the interrupted turn. Once the agent applies a `user.interrupt`, the `user.interrupt` event appears on the stream and the interrupted turn closes with a `session.status_idle` event. The agent then begins its next turn with the `user.message` that you sent after the interrupt.

That idle event has a `stop_reason.type` of `end_turn`, the same value that a turn gets when it completes on its own, so your exit condition matched it. Keep reading past that event to see the redirected turn. One exception: a running workflow run can keep the session `running`, and the idle event might not arrive. Managed Agents is in beta.